**Which models a Claude Code plugin eval uses**

Two model roles exist in a plugin eval: the agent being tested and the judge behind `llm` and `baseline` graders. Grading falls to the background-task model unless you set `--judge-model`. The tested agent follows a fallback order when no flag is given: first the `model` in the case, next the `ANTHROPIC_MODEL` variable when present, and last Claude Code's default. To choose the agent's model yourself, pass `--model` to `claude plugin eval`, which is available in Claude Code v2.1.269 or later.